A subagent tool's description needs rewriting only when Claude Fable 5.2 starts more subagents than the tasks call for. A rewrite helps most in a harness that already invites delegation and where subagents take a large share of token use. With a plain description and no other prompt asking for delegation, a change is likely unnecessary. If the system prompt, skills or agent files tell the model to delegate, those lines come first in the review.